Claude Tag, which adds @Claude to a channel, receives its IT help channel job through one message sent once in that channel. From then on, Claude answers each new request in its thread, asks for anything missing and passes what it cannot resolve to the owner, the person who decides on requests. If the channel's history does not show who the owner is or where the policies are kept, add both to the message.